**One `view` command for folders and files**

`view` is the read command of the Claude API memory tool, and its `path` field may name either a directory or a file. An optional `view_range` narrows a text-file view to chosen lines:

```json
{
  "command": "view",
  "path": "/memories/notes.txt",
  "view_range": [1, 10]
}
```

The pair has the form `[start_line, end_line]`, so this request covers lines 1 through 10. With `-1` in the second position, the view runs from `start_line` to the end of the file. Your client-side handler implements these rules.